**Q: How many tabs should the Excel model from the initiating-coverage skill have, and what are they?**

A: Fifteen or more. The initiating-coverage skill belongs to the equity-research plugin in Anthropic's anthropics/financial-services GitHub repository, and its quality control checklist calls for "15+ tabs" in the XLS financial model that accompanies the DOCX initiation report. The checklist names these tabs: Executive Summary, Assumptions, Historical Financials, Revenue Model, Operating Expenses, Income Statement, Balance Sheet, Cash Flow, Supporting Schedules, DCF Valuation (discounted cash flow), Comps Analysis (comparable companies), Precedent Transactions, Scenarios, Sensitivity Analysis and Charts. That list comes to exactly 15, so a workbook containing every named tab meets the count.